**Q: Curious about beta features in the Claude Agent SDK for Python. Where do I switch them on, and which names are valid?**

Beta features are enabled through the `betas` field of `ClaudeAgentOptions`. The valid names come from `SdkBeta`, the literal type for SDK beta features, which has exactly one value:

```python
SdkBeta = Literal["context-1m-2025-08-07"]
```

If your goal is a session with a 1M-token context window, look at the `model` field of `ClaudeAgentOptions`. Set it to a model that has that window by default, such as `claude-opus-5-5`, whose sessions compact near 400K tokens by default. Alternatively, set it to the `[1m]` variant of a model that has one, such as `claude-opus-4-6[1m]`.